Overnight, a genealogy site compiles long family histories in a background job that waits for each full reply. By day, members watch shorter chapters appear live in an editor. Both paths sometimes stop before the text is done, and the maintainer assumes that picking up a stopped reply is only possible on the live, streamed path.

Resumable Messages on the Claude API covers both. A request that enables the feature can pause with streaming or without it, so the nightly job and the editor can each resume a turn. In either mode, a paused response that can continue carries a token under `stop_details.resumption`.

The feature is in beta. Its beta header is `resumption-2026-10-08`, and it works with supported models such as `claude-sonnet-5-5` and `claude-opus-5-6`.